**Filling in a workspace resource's `id` without hard-coding it**

A Claude Tag workspace resource in Terraform wants an `slws_` ID, Claude Tag's identifier for the Slack workspace. Terraform can resolve it from Slack's own ID:

```hcl
data "anthropic_beta_claude_tag_slack_workspace" "main" {
  find_one_by = {
    slack_workspace_id = "T01ABCD2EFG"
  }
}
```

Inside the resource, whose type name is identical, refer to the result:

```hcl
id = data.anthropic_beta_claude_tag_slack_workspace.main.id
```

The lookup is done by the `anthropic_beta_claude_tag_slack_workspace` data source, available through the Claude Tag API beta to Claude Enterprise organizations.